# Troubleshooting: `POST /v1/sessions` does not accept the request

This entry covers optional parameters to check when creating a Managed Agents session in the Claude API (beta) goes wrong.

**Rejected with reason `model_not_budgetable`.** The request included `budget`, an enforced spend ceiling for the session whose amount is in cents ("500" is $5). A budget requires a public list price for every model the session can run. That includes the agent's model and the model of each callable agent, so a single model without a list price is enough to cause the rejection. Dropping `budget` avoids the check, but the session is then uncapped.

**Creation fails after turning on `async_tools`.** This setting decides whether the agent can keep working and respond to messages while its tool calls run. Only select models support it. With `enabled`, creation returns an error if the model lacks that support. Omitting the parameter leaves it at its default, which is disabled.

**Problems with `initial_events`.** This array holds events sent to the session at creation, and they are processed in order. Confirm two things:

- It has no more than 50 entries.
- Each entry is a `user.message` or a `user.define_outcome` event, the only two kinds supported. The second defines an outcome for the agent to work toward, and the agent starts on receipt.

**Oversized labels.** The `metadata` map is limited to 16 key-value pairs of strings, with keys of up to 64 characters and values of up to 512. The human-readable `title` has a maximum length of 500 characters.